"Why didn't this break?" asks a developer reviewing a climbing gym's route-setting assistant. Two Claude models share each chat with different system prompts and tools, yet the Claude API reports no prefix break, meaning no finding that the conversation before a `thinking` block changed.

Two cases explain a pass:

1. The other model's thinking blocks carry no conversation record, so a differing prompt has nothing to conflict with. This was observed with Claude Opus 5.
2. The current model cannot read the other model's blocks. The model check runs first and drops them, and unreadable blocks are never prefix-checked.

Outside those cases the setup fails: when a model that runs the check reads blocks from another that runs it, as Claude Opus 5.5 does with Claude Sonnet 5.5, both need the same `system` and `tools`.